# Worked example: what sits behind a support manager's agent on Dust

Consider a support manager who wants to turn ticket routing into a system on Dust, the platform for building company AI agents. Dust would call this person an AI operator: someone close enough to the work to build what automates it. CTO Stanislas Polu noted that such people are not always engineers. As Anthropic's case study of Dust describes it, these parts of the platform support the job.

**Building.** The manager works in Dust's no-code agent builder.

**Choosing a model.** The LLM picker is a dropdown menu, and selecting Claude or another model requires no code changes. An automatic router was described as coming soon. Because each model has its own prompting and context strategy beneath the interface, a more capable model adds no complexity for the user. Dust said Claude, with no version specified, consistently stood out in its comparisons for instruction-following, nuanced writing and reliable tool use.

**Finding context.** A retrieval pipeline connects more than 100 data sources, and a delegation framework can spread work across sub-agents.

**Acting.** If the agent needs to create an issue or query a database, it can reach any compatible tool through the Model Context Protocol (MCP), Anthropic's open standard for connecting models to tools. Dust is the MCP client here, so no custom integration is built per tool. Dust is also an MCP server, exposing its agents and context to other MCP-aware systems.

**Staying in bounds.** Permission-aware retrieval, role-based access and audit logs hold the agent to the data and tools its user is cleared for.

Polu framed Dust's aim as agents accurate and capable enough to be trusted with real work, saying, "You can't save time with AI you don't trust."